The Scriptivox plugin for Claude runs on the user's own Scriptivox account. At the time of connecting, the user picks one of two ways to use it: their Scriptivox plan, which carries the same minutes and limits as the website, or their API credits. During the same step the user also decides how much Claude may do.